Adding observability to a complex agent after the fact is painful, so it is best built in on day one. The payoff comes when an agent errs or makes a questionable call: the team can follow the exact path that led to the result. Anthropic sums up this advice as "Make agent decisions visible", one of its recommendations in the article "Building AI agents for startups".